While setting up a document assistant for his small publishing house, an IT generalist stops to ask where the credential that opens the company's file space will be kept, and whether the AI itself gets to see it. The house stores its files in Voltn, a European file sharing and collaboration platform, and he is looking at the Voltn connector in the Claude marketplace. Each user signs in with their own Voltn account through OAuth, which produces an access token, the credential used to act on that account. According to the connector's listing, the Voltn access token stays on the server and is never exposed to the AI. The listing presents this as part of the connector's "Security by design".